**Paging through Linear issues**

At most 250 issues come back in one page of the `issues` field in the Linear GraphQL API; `first` sets that page size. To continue, a client reads `pageInfo.endCursor` from the response and passes it as `after`. Results can be ordered by `createdAt` or `updatedAt` through `orderBy`, narrowed with `filter`, and `includeArchived` is available too. The `last`/`before` pair is the alternative to `first`/`after`. The linear-api skill in the claude-tag-plugins repository calls such list fields connections and states that all list fields are connections.

```graphql
issues(first: 250, after: "cursor", orderBy: createdAt) {
  nodes { id }
  pageInfo { hasNextPage endCursor }
}
```